**Can I get a workspace's actual rate limits in a single call?**

*I list a workspace's limits through the Admin API and only get back the few values we customized. Must I fetch the organization's limits separately and merge them myself?*

You can skip the merge. The Rate Limits API, part of Claude Platform's Admin API, has a workspace list endpoint at `/v1/organizations/workspaces/{workspace_id}/rate_limits`, and by default it reports only overrides, meaning values stored on that workspace. Add the optional query parameter `include_inherited=true` and one request returns the workspace's applicable limits: its overrides plus the values it inherits from the organization.

The parameter defaults to `false`, which explains what you saw. It accepts booleans only, and any non-boolean value gets a 400 error.